**The four cases for Claude Opus 5.6 under Legacy ZDR**

Eligibility for Claude Opus 5.6 under legacy zero data retention (Legacy ZDR) is sorted into four cases, and an organization follows the first one that fits:

1. It runs a platform that offers Claude to its own customers.
2. It uses Claude through a cloud provider.
3. It has an Anthropic account team.
4. It has no account team.

Cases 1 through 3 start by asking the account team about eligibility. Case 4 means applying in the Verification Portal, unless the organization already qualifies for Enterprise Frontier Safeguards.